A security analyst at an online retailer worries that a signed token from the deployment pipeline could be copied from a log and exchanged with Anthropic a second time. She wants each token to work once.

The setting for this is `check_jti` on the federation issuer, the Claude API's record of a trusted external OIDC provider. This boolean controls whether the jwt-bearer exchange enforces JTI single-use, which is replay protection, for tokens from that issuer. She sends this body to the Update Federation Issuer endpoint, `POST /v1/organizations/federation_issuers/{federation_issuer_id}`, using an OAuth access token with the `org:admin` scope:

```json
{"check_jti": true}
```

There is an exception: the check applies only to assertions that carry a `jti` claim. Tokens without one are accepted with no single-use enforcement, so she should confirm that the pipeline's tokens include `jti`.